**I wrote a PHP loop that prints the ID of everything attached to a Claude Managed Agents session. I assumed each entry has an `id`. Is that safe?**

That assumption fails for one type. `$client->beta->sessions->resources->list($session->id)` returns the session's resources in its `data` property, and every entry carries a `type`. Entries whose type is `memory_store` have no `id`, so check the type and skip them before reading `$entry->id`:

```php
$listed = $client->beta->sessions->resources->list($session->id);
foreach ($listed->data as $entry) {
    if ($entry->type === 'memory_store') continue; // has no id
    echo "{$entry->id} {$entry->type}\n";
}
```

With that guard in place, the loop prints an ID and a type for each remaining resource on the session. The call is part of the `beta` namespace of the Claude PHP SDK.